**Why the scientist drafts and Claude refines**

Knowledge of what a good result looks like belongs to the person doing the work, so that person writes down the standard before asking AI for help. Three attributes of a good output are enough to begin, with one line after each describing a pass. Only then does the author ask Claude to make the draft sharper. This is the order that the AI Fluency for Scientists (beta) course on Claude Academy recommends for writing an eval for a skill.